**Don't sessions launched from `claude agents` always run in auto mode, whatever my settings.json says? And do the skip-permissions flags survive backgrounding?**

The auto mode override was the earlier behavior. Claude Code 2.1.143 (May 15, 2026) made background sessions launched from `claude agents` honor `permissions.defaultMode` from settings.json instead of overriding it to auto mode.

Two related changes shipped in that release. `claude --bg --dangerously-skip-permissions` persisted when a background session was retired and later woken. Separately, `/bg` and `←`-detach (detaching with the left arrow) preserved `--allow-dangerously-skip-permissions`, so the forked worker kept bypass-permissions available among the modes in its Shift+Tab cycle.